`stop_reason: "pause_turn"` ends a Claude API batch response when the server-side agentic loop reaches its per-turn iteration limit. That limit is higher in a batch than for synchronous requests, though the loop otherwise runs the same way. Submitting a follow-up request with the returned content continues the turn. All server tools, the tools that Anthropic runs, support batch processing. Common workloads include adding web information to a dataset, checking many documents against current sources, and running analysis code over many files.